**Hi! First week with the Claude Tag API. Adding a domain entry to our Bundle gives a 403 that mentions "remote sessions", and so does adding a repo. Are those related?**

They share one cause. The code `remote_sessions_not_enabled` means that your organization isn't enabled to run Claude's sessions in the cloud. Such an organization can't add repositories or plugins to a Claude Tag Bundle, and it can't add or update credentials or domain entries either.

Because the limit sits with the organization, ask your Anthropic account team what your organization can change. The Claude Tag API is in beta and available to Claude Enterprise organizations only.